Anthropic's repository-task runs with a 128,000-token output cap show how seldom an agent turn gets very long. Turns above 16,384 tokens made up 0.56% of the total for Claude Opus 5.5 and 0.46% for Claude Fable 5.1. Claude Fable 5.2 had a larger share, 1.7%, or 303 of 17,750 turns, a count that includes attempts canceled and run again.